**Q: I corrected a thread in my Claude Code project yesterday. How do I make sure the next threads get that fix too, so I'm not repeating myself?**

Add one step: when you correct a thread, also tell Claude to remember the correction. In Claude Code Projects (public beta), that puts it into project memory, the notes Claude keeps about the project, and later cloud threads start with it. For example: "Use the staging branch for these fixes, and remember that for this project."

Two conditions matter. Memory must be on in claude.ai for Claude to read and save project memory. Also, a thread that runs on your own computer through Remote Control starts without the project's memory files loaded.